Developers who work in VS Code or JetBrains can get Claude's capabilities inside those development environments, keeping their established workflows intact while AI assistance sits close at hand. The route is a set of IDE extensions offered by Bito, a company that builds its AI developer tools on Claude.